**Unfamiliar blocks in a Claude API response**

*Q: My parser assumed everything in `response.content` is text. After I enabled a tool that Anthropic runs, I'm seeing other block types. What are they?*

A: That assumption no longer holds once you use server tools, the Claude Platform tools that Anthropic executes for you. The usual `text` blocks still appear, and two more kinds can show up beside them. A `server_tool_use` block records the call Claude made, and in the Anthropic Python SDK you read it through `block.name` and `block.input`. A tool result block holds what the tool produced. For code execution, the result block has the type `bash_code_execution_tool_result`. Have your parser check `block.type` before it reads `block.text`, so that each kind of block is handled separately.